# Worked example: reading one local session from the Claude Compliance API

Suppose `GET /v1/compliance/apps/sessions/local`, the List local sessions endpoint of the Claude Compliance API, answers with HTTP 200 and this body:

```json
{
  "data": [
    {
      "type": "compliance_local_session",
      "id": "clls_eyJ2IjoxLCJvIjoiOWEx…",
      "organization_uuid": "9a1e0000-0000-0000-0000-000000000000",
      "workspace_id": "wrkspc_01SvYKoWVRVHoEbwESNvzYdR",
      "user": {
        "id": "user_01GpKpLmNoPqRsTuVwXyZaBc",
        "email_address": "engineer@example.com"
      },
      "product_surface": "cowork",
      "created_at": "2026-07-09T14:02:11Z",
      "updated_at": "2026-07-09T15:47:33Z"
    }
  ]
}
```

**What came back?** The outer value is an object, and its `data` array holds the session objects. Here it holds one, marked by a `type` of `"compliance_local_session"`.

**Where did it run?** `product_surface` names the product. The value `"cowork"` means Cowork in Claude Desktop on the user's machine.

**Who ran it?** `user` is a nested object with two fields, `id` and `email_address`. The ID is always set. The email is null if the account has been deleted or the user no longer belongs to an organization that the key may read.

**Which ID is which?** Three carry prefixes: `clls_` for the session, `wrkspc_` for the workspace and `user_` for the person. `organization_uuid` has no prefix and is a plain UUID for the child organization that owns the session. Treat the session `id` as opaque, since its format may change without notice.

**When was it active?** Both timestamps are RFC 3339 in UTC. The first retained inference call came at 14:02:11 on 2026-07-09, as `created_at` shows. `updated_at` reads 15:47:33 that day; on the list endpoint it is a lower bound for the last retained call.